# Troubleshooting: token caps and runaway turns in a manual zoom-tool loop

These entries apply to a Python loop that calls `client.messages.create` repeatedly and offers Claude a `zoom` tool for magnifying image regions. The fixes come from `ask_with_zoom_tool_manual`, the hand-written loop in the Claude Cookbook, which requests `max_tokens=8192` per turn.

**A zoom request never gets a result.** The turn produced a complete tool call and then reached the token cap, and the loop looked only at `stop_reason`. Collect the calls from the content and execute them whenever the list is non-empty:

```python
tool_calls = [block for block in response.content if block.type == "tool_use"]
```

**The loop crashes with `TypeError`.** A malformed call reached `handle_zoom`, the function that crops and magnifies. A missing coordinate is one cause, possible when a turn is cut off mid-call. Catch the exception and send the message back as the tool result, which lets the model correct its call. Below, `originals` holds the full images, `views` the resized copies, and `inputs` the call's arguments.

```python
try:
    result = handle_zoom(originals[image_index], views[image_index].size, **inputs)
except TypeError as e:
    result = [{"type": "text", "text": f"Error: invalid zoom arguments ({e})"}]
```

**The answer is empty.** Check for `stop_reason == "max_tokens"` on a turn that has content but no text block and no tool call. Append that partial assistant turn, then a user message reading "You ran out of output tokens. State your final answer concisely now." Set a `nudged` flag so that this happens once only.

**The loop runs longer than expected.** The manual version uses `while True` and ends only when the model stops. The Cookbook's equivalent built on the SDK's `tool_runner` helper caps iterations at 20 and pause-turn re-entries at 5, although the two match in the common path. For production use, give the manual loop a cap of your own.